Site reliability engineer Hana inherited a log-search service that admits any request whose token has a good Anthropic signature. She wants a checklist to audit it against, since its callers are Claude Code sessions in a self-hosted environment (public beta, Team and Enterprise plans).

A signature check is only one of seven steps for verifying the JWT in `CLAUDE_CODE_SESSION_ACCESS_TOKEN`:

1. Require the `sk-ant-cc-` prefix, then remove it.
2. Accept only ES256, ES384, or ES512, and verify the signature with the published key matching `kid`.
3. Reject the token unless `iss` is exactly `ccr`.
4. Require the `aud` array to contain her environment ID, `ccpool_...`.
5. Require `ccr:role` to be exactly `session_worker`.
6. Reject the token if `exp` is in the past.
7. Read the creator's identity from the `act` claim.